A pre-meeting briefing, a summary, a slide, and a follow-up email are four things a user might ask Claude to produce from meeting notes. The briefing draws on an earlier decision, the summary covers the last meeting's decisions and action items, the slide is built from a standup meeting's decision, and the email for a client meeting lists decisions, owners and next steps. All four appear as example requests in the Claude marketplace listing for the Meeting.ai connector.